**How to write the sample size determination (Section 9.2)**

These steps follow FDA-Clinical-Protocol-Template.md, the protocol template bundled with the clinical-trial-protocol skill in Anthropic's anthropics/healthcare repository. The aim of Section 9.2 is a calculation that others can validate and an enrollment target whose feasibility, for both enrolling and following participants, they can judge.

1. State how many participants will be recruited, screened and enrolled to give adequate power for testing the key hypotheses.
2. Name the outcome measure behind the calculation, which is almost always the primary variable, and the test statistic.
3. Write out the null and alternative hypotheses, the Type I error rate (alpha) and the power level; the template's example is 80% power.
4. Give assumptions for each study arm. A dichotomous outcome needs an assumed event rate, and a continuous outcome needs a mean and variance. Justify and reference them with historical data as much as possible.
5. Identify the statistical method used to calculate the sample size, and cite a reference for it and for any software used.
6. Describe the anticipated impact on study power of dropout rates, withdrawal, cross-over to other study arms, missing data and similar losses.
7. If interim analyses are planned, explain the method for adjusting the calculations for them. Section 9.4.6, Planned Interim Analyses, covers those analyses.
8. Present calculations from a suitable range of assumptions, so that the robustness of the proposed sample size can be gauged.
9. Discuss whether the sample size provides sufficient power for secondary endpoints or exploratory analyses, such as subgroup analyses or moderator analyses involving an interaction term.

The skill's README warns that generated protocols are preliminary and do not substitute for professional biostatistician review.